`Resources`, on `anthropic.BetaSessionNewParams` in the Go SDK, can list more than one GitHub repository for a single Claude Managed Agents session. Every repository takes its own `OfGitHubRepository` entry, and every entry sets its own `URL`, `MountPath` and `AuthorizationToken`.

```go
resources := []anthropic.BetaSessionNewParamsResourceUnion{
    {OfGitHubRepository: &anthropic.BetaManagedAgentsGitHubRepositoryResourceParams{
        URL:                "https://github.com/org/frontend",
        MountPath:          anthropic.String("/workspace/frontend"),
        AuthorizationToken: "ghp_your_github_token",
    }},
    {OfGitHubRepository: &anthropic.BetaManagedAgentsGitHubRepositoryResourceParams{
        URL:                "https://github.com/org/backend",
        MountPath:          anthropic.String("/workspace/backend"),
        AuthorizationToken: "ghp_your_github_token",
    }},
}
```

The slice is then set as `Resources: resources` in the call to `client.Beta.Sessions.New`.